**How can I tell which version of a plugin Claude Code installed, and where the actual files ended up?**

Look under `~/.claude/plugins/`. The file `installed_plugins.json` holds a record of every plugin install, and each record carries three values: `scope`, `installPath`, and `version`. The plugin files themselves sit in the `cache/` directory alongside it. These two locations show what Claude Code has on disk, which can differ from what your open session is running. A session keeps the plugin set it loaded at startup or at its last reload, so after an update made outside the `/plugin` panel, run `/reload-plugins` or start a new session.